**Q: My Go program can't verify TLS certificates when I run it under srt on a Mac. Is there a setting for that, and what does it cost me?**

There is: `enableWeakerNetworkIsolation`. On macOS, this Anthropic Sandbox Runtime (srt) option re-enables access to `com.apple.trustd.agent`, which Go programs need in order to verify TLS certificates via the macOS Security framework.

The cost is a potential data exfiltration vector through the trustd service. For that reason, the option should be enabled only when Go TLS verification is required. One such case is using `httpProxyPort` with a MITM (man-in-the-middle) proxy and a custom CA. If nothing in your sandbox requires Go TLS verification, leave it off.